**Answering a beta tester's question about page copies**

A hobbyist's app tracks vintage camera listings by having Claude open auction pages, scroll, and read prices. One curious beta tester asks whose machine does the clicking and whether Anthropic stores the pages. The developer needs an accurate reply.

The app uses the browser use tool (`browser_toolset_20260801`), which is client-side: Claude issues calls such as `navigate` and `read_page`, and the app executes them with its own browser automation. Anthropic does not run those browser actions, and it does not retain page content beyond standard API handling. Screenshots, page text, and tab state that the app returns are API request content, so they follow the standard retention policy, or a zero data retention (ZDR) arrangement if the developer has one. The tool's ZDR status is Eligible, with restrictions that apply to Covered Models.